Kwame, an identity admin at a retail chain, has staff who belong to two organizations: the old Claude Enterprise one and a new Enterprise Admin Console organization for Claude Desktop on 3P, which runs inference on the chain's cloud provider. He wants them all working in the new one, with no way around it.

In the console he turns on **Require this organization in Claude Desktop**, so members of both organizations must switch. The setting doesn't enforce sign-in, though. Enforcement comes from `forceLoginOrgUUID`, a key deployed in a machine-level managed profile that limits which organizations users can sign in to in Claude Desktop. After the last wave of users has moved, Kwame removes the Claude Enterprise organization's ID from that key, leaving it in place only for users who keep Claude Enterprise.